**What `organization_id` tells you about a Compliance API Activity Feed entry**

Every entry in the Activity Feed of Anthropic's Compliance API has an `organization_id` field, and several of the feed's visibility rules depend on whether that field holds a value.

A `null` value marks, among other events, activities that belong to a member's account and not to any single organization. Two conditions govern them. The feed records them only when the member's email address is on a domain that the parent organization has verified, and it returns them only to a key for the parent organization. An organization that has no parent organization above it receives none of them.

A key restricted to one linked organization never returns these account-level entries. It reads copies of sign-ins and sign-outs in their place. On a copy, `organization_id` identifies the organization that received the copy, and the `id` is the copy's own, distinct from the original's.

One type falls on both sides. A change to personal settings, `claude_user_settings_updated`, counts as account-level when the field is `null`. When the field is filled, the activity belongs to that organization and the account-level rules do not touch it, so the type name alone cannot classify it:

```python
def is_account_level_settings_change(activity):
    return (
        activity["type"] == "claude_user_settings_updated"
        and activity["organization_id"] is None
    )
```

Consent activities run the opposite way. The feed returns `user_consent_recorded` and `user_consent_revoked` only when `organization_id` is present. The date of recording makes no difference, so an old consent activity without an organization is withheld just as a new one is.